Consider a test fixture that makes a request and returns the raw result, with the `.text` access sitting in a different file. For the `anthropic` Python SDK 1.x, that access must be updated even though no request is visible nearby. A `.text` or `.parse()` on some unrelated object in the same test must be left as it is, and a read that is already awaited must not be awaited again. The deciding test is origin: the value has to trace back, through variables, return values or fixtures, to a `.with_raw_response.` call.